The status-report skill in Anthropic's Operations plugin has instructions for chat and calendar connectors, which it writes as the placeholders `~~chat` and `~~calendar`. If chat is connected, Claude is told to scan recent team discussions for decisions and blockers to include, and to offer to post the finished report to a channel. If a calendar is connected, Claude is told to reference key meetings and decisions from the reporting period.